`mcp-tunnel` is the name that Helm troubleshooting commands for Claude Enterprise MCP tunnels assume, together with the values file `values.yaml`. An install with another name uses that name in each step and command. Docker Compose commands run in the install's deployment directory. Argo CD and `kubectl apply` installs, Kustomize included, follow the Helm instructions wherever the tool has none of its own. These defaults hold unless a step says otherwise. A typical command:

```bash
kubectl -n mcp-tunnel logs job/mcp-tunnel-setup
```